**Q: Where do bad `mail` or `console.url` values get reported on a self-hosted Claude Managed Agents server? And does correcting the file take effect on its own?**

They are reported as messages in the server log. For the mail errors there is a second place, because the `check-mail` command shows those too. Correcting the value isn't the last step: restart the server after each fix.

Search the log before any restart. On Docker Compose:

```bash
docker compose logs migrate cma-server
```

On Kubernetes:

```bash
kubectl -n cma-server logs -l anthropic.com/role=server --tail=-1 --prefix
```

If you run `docker compose up`, use a terminal with no `ANTHROPIC_`, `CMA_`, `SSL_CERT_`, or proxy variables set, and the same `COMPOSE_FILE` value or `-f` options that started the stack.